**Decision guide: which part of the Omitly plugin fits the task**

The Omitly plugin for Claude includes four items: an Omitly component that runs on the user's computer, omitly-pre-send, omitly-redaction and the `/check` command. The plugin's marketplace listing describes a purpose for each of the last three, and those purposes can be matched to situations.

**One or more PDFs are about to go out.** This is the case for omitly-pre-send, which the listing calls the "Last step before a PDF leaves the firm." It is meant for the moment when the user is about to send, serve, produce, file, share or send for signature one or more PDFs. The files may be local or attached. A data-subject access response is one example that the listing gives.

**A PDF has already been "redacted".** The item described for this is omitly-redaction. It re-checks documents that were treated with black boxes or black bars, or that were redacted in Preview or Acrobat. It also checks a local PDF for sensitive content that is still exposed or recoverable before the file leaves the machine.

**The user wants to run a check as a command.** The `/check` command examines a local PDF before it leaves the machine and looks for sensitive content that remains exposed or recoverable. According to the listing, it works on-device, so the PDF never leaves the user's machine.

The descriptions of omitly-redaction and `/check` overlap, since both cover the check of a local PDF for exposed or recoverable content. Attached PDFs are named in the description of omitly-pre-send.